The 478-problem set is the part of Anthropic's 482-problem SWE-bench Pro subset used for Claude Opus 5.5 and Claude Sonnet 5.5 comparisons. Those models ran on a version of the benchmark whose grading containers can reach only internal package mirrors. That version drops one problem because its test needs a live website. On three more problems the reference solution fails in that environment. Removing these four leaves 478.